**Obtaining the secret for an Anthropic organization webhook**

To verify the signed requests sent to an Anthropic organization webhook endpoint, the receiver needs the endpoint's signing secret. The way to get it is to call the API once the endpoint exists and keep the returned value:

```
POST /v1/organizations/webhooks/{webhook_endpoint_id}/regenerate_signing_secret
```

The `{webhook_endpoint_id}` placeholder takes the resource's `id`. This step happens outside Terraform, which never holds the secret, because `anthropic_beta_organization_webhook` in the Anthropic Terraform provider (public beta) has no attribute for it.